A rejected cap change on a running Claude Managed Agents session can trace back to the models it has used. When a budgeted session's usage comes to include a model that has no list price, updating `max_list_cost` is refused whatever the new amount is. The remaining way to resume the work is to take the session budget off entirely, which is irreversible since it can never be re-added. That update is `budget: null`.